A single MCP server entry in Claude Desktop on 3P can carry different values for Windows, macOS and Linux. The administrator writes the differing settings under `win32`, `darwin` or `linux`, and anything not repeated there comes from the main entry. An overriding list or map takes the place of the original entirely, with no merging. An error in one system's block removes the server everywhere, not just on that system. The `managedMcpServers` object that contains these three blocks is `platformOverrides`.